An exporter endpoint from one managed source never gets combined with credentials from a different one in Claude Code. If server-managed settings set only `OTEL_LOGS_EXPORTER` while a device's MDM policy sets `OTEL_EXPORTER_OTLP_*` keys, the device's keys don't fill the gaps, because the highest source that sets any variable in the group decides all of them. The group also includes the `OTEL_LOG_*` content-capture toggles and the beta tracing variables `BETA_TRACING_ENDPOINT` and `ENABLE_BETA_TRACING_DETAILED`. This exception to per-key `env` merging is called the telemetry unit.